**Case study: one Opus version behaves differently in an advisor test matrix**

A team evaluating Claude Platform's advisor tool plans a test matrix on Claude Models on Google Cloud (Anthropic managed). The tool pairs a faster executor model with a higher-intelligence advisor model that supplies guidance mid-generation. The team cares about two families, so it starts from what Google Cloud lists for the Messages API in beta: Claude Opus 4.6, 4.7, 4.8, 5, 5.5 and 5.6, and Claude Sonnet 4.6, 5, 5.5 and 5.6.

**First finding: access is opt-in.** Claude Platform uses beta headers so that developers can try experimental features and new model capabilities ahead of their arrival in the standard API. The advisor tool's header, `advisor-tool-2026-03-01`, is listed against the Messages API, so the test harness attaches it to each request.

**Second finding: a listed model can carry a condition.** Claude Opus 5.6 is on the list, but it is a Covered Model. Covered Models require 30-day data retention unless the organization qualifies to use them with zero data retention, and this holds when the Covered Model is only the advisor. If the organization or workspace doesn't meet the requirement, the request fails. The team checks this before scheduling the Claude Opus 5.6 runs, and notes Claude Opus 5.5 as the substitute because it isn't a Covered Model and can advise the same executors.

**Third finding: results have to be saved by the caller.** The advisor tool is eligible for zero data retention, with the Covered Models restriction above limiting that eligibility. Advisor output is returned in the API response, and nothing is stored server-side once the response has been delivered. To compare advice across runs, the harness records each response as it arrives.